Marisol runs a dog grooming salon and has eight customer reviews waiting for a reply. She is short on time and would like to say yes once and have every reply go out.

The review-reputation skill in Anthropic's Small Business plugin tells Claude to work differently. Claude presents each drafted public response next to the review it answers and gets the owner's yes on that particular response before posting it. Approval happens one at a time. The skill's gotchas file gives the reason: "a batch approval on eight public responses is how the wrong one goes live." It also names the approach to avoid, which is drafting eight responses, posting them all, and only then showing the owner what went out. Marisol therefore reads eight pairs of review and draft, and approves each separately.